# Troubleshooting: MCP tunnel loses its connection after an egress policy change

**Applies to:** a running Claude Enterprise MCP tunnel stack on Helm that is being moved behind an HTTP forward proxy.

**Symptom.** The tunnel client, the container that connects the stack to Anthropic, lost its connection after the chart's egress policy removed the pods' direct route.

**Likely cause.** The client had no forward proxy address and was connecting directly. Such a client passes the log-based connection checks, then disconnects when the direct route closes. The change that removes the route belongs only after the client's `doctor` check shows each pod using the forward proxy.

**Diagnose the path.** Run this on every gateway pod:

```bash
kubectl -n mcp-tunnel exec <pod> -c tunnel-client -- \
  /tunnel-client doctor --config /etc/tunnel-client/config/tunnel-client-config.yaml
```

If a `relay.anthropic.com` hostname has no `path` line naming the forward proxy, set the address under `tunnel.client.extraEnv`, remove any `NO_PROXY` entry matching the hostname, and apply the change.

**Review the policy edit.** The forward proxy's entry under `networkPolicy.egress.mcpServers` was a temporary one, and it is the only entry that should have been removed. The rest stay.

**Confirm recovery.** List the pods and search their logs:

```bash
kubectl -n mcp-tunnel get pods -l app.kubernetes.io/component=gateway
kubectl -n mcp-tunnel logs -l app.kubernetes.io/component=gateway -c tunnel-client --prefix --tail=-1 |
  grep -E "relay authenticated|at capacity"
```

Healthy output has `2/2` under `READY` for each pod, route names in the `relay authenticated` lines, and no line containing `at capacity`. Replace `mcp-tunnel` with your install name if it is different.